**Q: Agent limits for Claude Code dynamic workflows?**

A: There are two. A dynamic workflow, the JavaScript orchestration script that Claude writes and the Claude Code runtime executes, runs up to 16 agents concurrently and at most 1,000 agents per run. The concurrency figure is a ceiling: machines with limited CPU cores run fewer agents at once. Planning more work than the concurrency limit is fine, because the runtime queues the extra work until a slot frees up. A fan-out of 100 verification agents therefore fits in a single run, with no more than 16 active at any moment. Many subagents use substantially more tokens, so factor that into large runs. The feature requires Claude Code v2.1.154+, and Agent SDK 0.2.90 and later bundle a compatible CLI.